**Why does job-post-builder want to know how I'll deliver the offer letter before anything has even been written, and what are my choices?**

The job-post-builder skill in Anthropic's Small Business plugin captures the offer delivery preference in Phase 1, its role intake, so that the right Phase 5 and 6 path is clear before any writing starts. There are two options. With "Send via DocuSign", the skill opens DocuSign in Chrome, uploads the letter, sets up the envelope and saves a draft for review before sending. With "Word doc only", it saves the offer letter as a `.docx` file and stops there, and you handle routing the letter yourself.